On a Monday morning, Dana, a support analyst at a sporting goods retailer, learns that weekend orders never reached the warehouse system. She needs to see which automated process ran, what failed, and whether anything is still running that should be stopped.

The Celigo connector for Claude, listed in the Claude marketplace, has tools named for exactly these questions about flows, their runs and their errors. For flows and their history there are list_flows and list_flow_runs. For failures there are list_flow_errors and get_flow_error_retry_data. To stop a run, the connector offers cancel_flow_run. Two further tools, list_current_jobs and list_execution_logs, cover jobs and execution logs. With the Celigo connector added to Claude, these seven tools are the ones that match Dana's investigation on Celigo's integrator.io platform.